A PDF-processing skill can show text extraction with pdfplumber as a quick start in SKILL.md, its main instruction file, and leave the form-filling guide, the API reference and common patterns in linked files:

```markdown
## Advanced features

- **Form filling**: See [FORMS.md](FORMS.md) for complete guide
- **API reference**: See [REFERENCE.md](REFERENCE.md) for all methods
- **Examples**: See [EXAMPLES.md](EXAMPLES.md) for common patterns
```

Each of the three files is meant to enter Claude's context only when it is needed. The skill-creator skill in the anthropics/financial-services repository calls this layout "High-level guide with references" and lists it as Pattern 1 of progressive disclosure.